**My ai-governance-legal profile is still sitting in the old plugin cache folder. I assume that means answering every interview question again from scratch?**

No, provided the old file is complete. The cold-start-interview skill in Anthropic's claude-for-legal repository migrates earlier setups. It looks for a populated CLAUDE.md, meaning one with no `[PLACEHOLDER]` markers, at the old cache path:

```
~/.claude/plugins/cache/claude-for-legal/ai-governance-legal/*/CLAUDE.md
```

If such a file exists there but not at the config path, `~/.claude/plugins/config/claude-for-legal/ai-governance-legal/CLAUDE.md`, the skill copies it to the config path and tells you what was migrated.